Claude buttons are the two buttons that Claude Platform OAuth (in beta) offers for use in an application. The sign-in button serves signing in with Claude, and the Linked billing button serves the Linked billing feature. Anthropic gives the pair one shared design, so they look alike, while each has its own words and links to its own route on the application's back end.